**There's a templates folder that the agent keeps "improving". What setting in a self-hosted Claude Managed Agents SDK worker stops the edits?**

List the folder in `read_only_roots` on `AgentToolContext` (`readOnlyRoots` in TypeScript, `ReadOnlyRoots` in Go). The `write` and `edit` tools then refuse any path under it. The file tools are still limited to the working directory plus `allowed_roots`, so a folder outside the working directory also has to be in `allowed_roots` for `read`, `glob` and `grep` to reach it.

This setting won't block a shell command: `bash` isn't constrained by either list. Memory store directories need no entry from you, because `EnvironmentWorker` adds the session's memory store directories to these lists itself.